**Six rounds, two reps, $15 a pass**

One pass over an eval for a Claude API app costs $15 at a single rep, and the plan calls for six improvement rounds with two reps each. Counting only the rounds gives $180, which misses the baseline measurement. Seven runs at two reps come to $210. That calculation is the total loop cost of an eval hill-climb, written `(N + 1) × R × $X` for N rounds, R reps and a one-rep pass price of $X.